Step five of Enterprise Frontier Safeguards setup (beta, Claude Platform), **Check your setup**, is a short test. Send the workspace test requests with no sensitive data. Watch the bucket chosen under **Sealed Safety Data storage** for new objects under `slab/` or `safeguards-data/slab/`. Once the first one arrives, wait 10 minutes before sending real traffic. If another workspace already sends data to that bucket, the objects don't show that your change took effect, so ask your Anthropic account team before real traffic goes out.